To find out when the cron schedule of a Claude Managed Agents deployment last started a run, look for a timestamp that counts scheduled runs only, because running the deployment manually leaves it unchanged. Before any scheduled run has completed it is null, and archiving the deployment does not erase it. The Anthropic Terraform provider's `anthropic_beta_deployment` data source exposes this actual start time as `schedule.cron.last_run_at`.